**Q: I've got a call with a startup next week and want to read up beforehand. If I add the Specter plugin to Claude, what sort of background could I dig into?**

Specter's listing in the Claude marketplace names four areas you can explore: funding histories, talent moves, revenue and valuation estimates, and competitors. Note the word "estimates": that is how Specter itself describes the revenue and valuation figures. Several of the plugin's tools have names that line up with these areas, including `get_company_funding_rounds`, `get_company_latest_revenue`, `get_company_latest_valuation` and `get_company_competitors`. The research happens directly in Claude and uses Specter's proprietary data and live signals.